**Results and public dataset of Anthropic's political bias testing**

Anthropic's political bias evaluation uses paired prompts, which ask Claude to address the same political topic from two perspectives. The company reports that in this testing its models maintain a high level of neutrality. It has also made the dataset available to the public, so that anyone can run the same tests and give Anthropic feedback.